**Paused on a `bash` call, and I have no custom tools**

*Self-hosted Claude Managed Agents. The session reports `requires_action`, but there's no custom tool call or confirmation request. What do I send?*

Nothing. Tools like `bash` are run by a worker serving the session's environment, and such calls don't usually pause a session. When about 3 minutes go by without any worker taking the call, though, the session pauses with a `stop_reason.type` of `requires_action` and stays that way until a worker returns the result.

Your code has no call to answer here. Leave the event stream open, and don't break out of your loop on that `session.status_idle` event. The turn picks up again once a worker runs the call.